Two ticket-resale companies have merged, and each brought its own SPIRE installation. A developer extending the listing-description writer to the acquired side plans to add a rule for the new workload names and point it at the issuer the first company registered with Anthropic.

That binding is wrong for Workload Identity Federation on the Claude API. A trust domain, the part of `spiffe://<trust-domain>/<path>` after the scheme, has its own signing keys and its own OIDC Discovery Provider, the SPIRE helper that publishes those keys. Each trust domain is therefore registered as a separate federation issuer:

```json
{
  "name": "spire-acquired",
  "issuer_url": "https://oidc-discovery.acquired.example.com",
  "jwks": { "type": "discovery" }
}
```

A federation rule is then bound, through its `issuer_id` (`fdis_...`), to the issuer that owns the SPIFFE IDs it matches. Rules for `spiffe://acquired.example.com/` workloads reference the new issuer, and the first company's rules keep theirs.